A developer builds a dashboard-generating agent on the Claude Agent SDK and leaves the system prompt out entirely, assuming the defaults will keep Claude Opus 5 from launching helper agents for trivial chart tweaks. Helpers keep appearing anyway.

Claude Code adds a delegation instruction of its own on Claude Opus 5 only when its `claude_code` system prompt preset is in use. With a custom system prompt, or with none, that instruction is absent, and Claude Opus 5 delegates to subagents more readily than prior models.

The developer can adopt the `claude_code` preset or supply a delegation instruction directly, for example:

```text
Delegate to a subagent only for large tasks that are genuinely independent and parallelizable, such as a wide multi-file investigation. Do not delegate work you can finish yourself in a handful of tool calls, and do not use subagents to verify or double-check your own work. If one subagent can complete the task, use one rather than several, and keep spawn counts low.
```